Priya runs engineering at a small tutoring company whose lessons happen on Zoom. She wants software that can follow each session's speech, shared screens and chat messages, and she would like a worked example to start from.

Anthropic's GitHub repository anthropics/knowledge-work-plugins has one. Its partner-built Zoom plugin, a Claude plugin for planning, building and debugging Zoom integrations, contains a skill named rtms. That skill holds an example guide at `skills/rtms/examples/rtms-bot.md`, or `partner-built/zoom-plugin/skills/rtms/examples/rtms-bot.md` from the repository root.

RTMS stands for Real-Time Media Streams. The guide covers building resilient RTMS bots that access meeting audio, video, transcription, screen share and chat without joining as a visible participant. It fits Priya's case because speech, shared screens and chat are all on that list. It also gives an architecture flow, prerequisites and retry settings for dropped connections.